**How to try Token Weather for one Claude Code session**

Token Weather is a small Claude Code mod that reports context window use as a weather forecast above the prompt. It comes from claude-code-playground, where it is offered as-is: it is not an official Anthropic product, and its README implies no support or maintenance. There are no dependencies to install and no third-party notices. It requires Claude Code 2.1.287 or later and a terminal.

1. Clone the repository and move to the mods folder:

```bash
git clone https://github.com/anthropics/claude-code-playground.git
cd claude-code-playground/claude-code/mods
```

2. Check the plugin:

```bash
claude plugin validate ./token-weather
```

3. Start a session with the mod loaded:

```bash
claude --plugin-dir ./token-weather
```

4. Send a prompt and wait for the turn to finish. The band takes a new reading when a main-loop turn completes, so it changes once per turn and holds still while Claude is working. A long turn that reads many files shows its effect only at the end, as the amount that the last turn added.

5. Keep working to build up the chart, which shows up to the last 12 turns as block characters.

The chart's history does not carry over. Starting a new session wipes it, and so does reloading the plugin, so a reload partway through work discards the turns recorded so far.

To install the mod rather than load it for a single session, use the local marketplace in the same folder:

```bash
claude plugin marketplace add ./
claude plugin install token-weather@claude-code-playground-mods --scope user
```